**Decision guide: choosing the next step for a Google Workspace SSO/SCIM mismatch in Claude**

SCIM provisioning creates Claude seats from Google Workspace, and SAML single sign-on (SSO) handles login. If they send different emails, people lose access. These questions select the remedy.

**Which plan is involved?** Enterprise plans and Console organizations using SCIM provisioning can have this mismatch. A Team plan cannot, since it has no SCIM provisioning.

**How many people are affected?** The same email format mismatch across most or all provisioned people indicates a systemic problem, fixed in the identity provider's SCIM attribute mapping. One or two affected people suggest an account-specific issue, so check those profiles directly.

**Did a mapping or a primary email just change?** Run a full re-sync, because an incremental sync leaves existing records untouched. For everyone assigned, suspend provisioning temporarily in the app's Auto-provisioning settings and re-enable it. For particular people, remove them from the app assignment and re-add them. Have people retry only after the provisioning logs show no errors and emails match the SAML format.

**Are logins failing with an out-of-seats error?** Ghost accounts, meaning seats provisioned under the wrong email, may be filling all contracted seats. Claude's Support team deprovisions them to free the seats, and people with the corrected email may need a new invitation or re-provisioning afterward.

**Is it time for Support?** Contact Support when SCIM and SSO attributes appear identical yet access fails, when you need the email Claude recorded at provisioning, when ghost accounts or rogue free organizations need cleanup, or when out-of-seats errors persist despite available contracted seats. Send your domain, the affected person's email and screenshots of the attribute mappings.